Crew leads at a moving company attach job files to a planning assistant: packing instructions in .docx, inventories in .xlsx, route exports in .csv, and checklists in .md. The developer is wiring up the Claude API's citations feature, which links answers to passages in supplied documents, and planned to wrap every attachment in a `document` block unchanged.

That plan holds for only part of the set. The `document` block doesn't support file types such as .docx and .xlsx. The app should convert those files to plain text and include the resulting content directly in the message content.

The .csv and .md files need no conversion, because they are plain text already. They can also be uploaded, provided that the upload states an explicit `text/plain` content type. An upload router therefore needs two branches: convert the Word and Excel files, and pass the text-based ones along as `text/plain`.